**Our security scanner flagged a trailing `*` in `subject_prefix` on the rule that lets our App Engine app reach the Claude API. The prefix is several digits long, so isn't this a false positive?**

The finding is real. In Anthropic Workload Identity Federation, the federation rule decides which Google-signed identity tokens can be exchanged for Claude API access. A Google token's `sub` claim holds the service account's numeric unique ID, which is opaque and has no stable prefix, so its leading digits don't mark out your accounts as a group.

A `subject_prefix` ending in `*` therefore matches arbitrary service accounts across every Google Cloud project, and any of those accounts could obtain a federated Anthropic token. Remove `subject_prefix` from the rule and put the full numeric ID in `claims.sub`.